Disallowing Anthropic's bots is one of the methods that a site owner can use to block or remove a website from Claude web search. It is applicable to all content types. Anthropic treats it as a separate option from disallowing crawling with robots.txt rules aimed at its search partners' bots, which covers images and video, and Anthropic provides separate instructions for disallowing its own bots.